**`"budget": null` in a session update**

`"budget": null`, sent in a session update, removes the spend cap from a Claude Managed Agents (beta) session entirely. Any work that the budget had paused resumes, and the `session.updated` event produced by the change carries `budget` set to `null`. The Python SDK spells the null value as `None`; `session` below is an existing budgeted session. A session whose budget is removed cannot receive a new one.

```python
unbudgeted_session = client.beta.sessions.update(session.id, budget=None)
print(unbudgeted_session.budget)  # None
```